Friday is demo day for a climbing-gym route-description tool, and the developer has to tell IT on Monday exactly which access to grant. A vague request for "Azure permissions" came back unanswered last time.

For Claude in Microsoft Foundry, the required list before provisioning has three items:

- An active Azure subscription.
- Access to the Foundry portal at https://ai.azure.com/.
- An Azure role-based access control (RBAC) role for the Foundry resource that he creates. **Foundry User** and **Cognitive Services User** are examples of suitable roles.

A Foundry resource holds the security and billing configuration, and Claude deployments are created inside it. His ticket names the subscription, the portal, and one of those two roles on the resource. He lists the Azure CLI separately as optional, because it serves to get Microsoft Entra ID tokens.